# What changes at `xhigh` effort: three observations from Anthropic's coding runs

Effort is the Claude Platform setting that exchanges cost for intelligence on a request. Anthropic's September 2026 runs on its SWE-bench Pro subset show three differences between `high` and `xhigh`.

**The bill grew much faster than the score.** Claude Opus 5.5 gained about 1.4 points at `xhigh` and cost 2.5 times as much as at `high`. One run supports the `xhigh` figure, whereas `low`, `medium` and `high` each average two, all from September 19 to 20, 2026.

**The per-turn cap began to cut attempts off.** Those runs limited each turn to 16,384 tokens. Claude Opus 5.5 lost 2 attempts to the cap at `xhigh` and none at the three lower settings. The level at which this starts depends on the model. Claude Fable 5.2 already had 8 of 463 attempts cut off at `high`, counted as failures, and none at `low`. Claude Sonnet 5.5 had none at `medium` or `high`.

**An advisor finally got consulted, but rarely.** The advisor tool lets the model doing the task consult a second model. On September 24, 2026, Claude Sonnet 5.5 had a Claude Opus 5.5 advisor for one attempt on each of 20 problems. At its default, `high`, it never consulted. At `xhigh` it consulted on 3 problems, or on 4 when given the coding system prompt that the advisor tool's documentation suggests. The same prompt left the count at zero at `high`. Every consult occurred on the attempts with the most turns.

A team trying `xhigh` can track all three quantities in its own trial: cost per task, attempts cut off by its token cap, and the number of advisor consults.